`ANTHROPIC_API_KEY` takes priority over your sign-in or token in the Claude SDK and CLI: when the variable is set, they send it instead. On the Claude API, this is what to check when a request to add, change, or delete an OpenTelemetry destination fails. Remove the variable from your shell before you make the request again:

```bash
unset ANTHROPIC_API_KEY
```

Adding and changing destinations also requires the admin role in a Claude Console organization.